Anyone on the internet can send a POST request to the endpoint Malik set up for his real-estate agency's Zoom integration. He wants a way to accept only the messages that carry a valid Zoom signature.

The Zoom plugin for Claude, partner-built and kept in anthropics/knowledge-work-plugins, gives the method in its `setup-zoom-webhooks` skill. The receiver builds the string `v0:{timestamp}:{body}`, taking the timestamp from the `x-zm-request-timestamp` header and the body from the request. It computes an HMAC-SHA256 of that string as a hex digest, keyed with the webhook secret token:

```javascript
const crypto = require('crypto');

const payload = `v0:${timestamp}:${body}`;
const hash = crypto.createHmac('sha256', WEBHOOK_SECRET)
  .update(payload).digest('hex');
```

Malik then checks that the `x-zm-signature` header equals `v0=` followed by that hash. The string being hashed starts with `v0:` and a colon, while the header value starts with `v0=` and an equals sign.